**Rule 18 in the oncall-kit weather-week example**

Rule 18 is cited in the fictional weather-week log of Anthropic's anthropics/oncall-kit repository as "a missing signal is not a green signal". It applies when the weather routine, which rates system health with a mood, cannot get its data. After a failed metrics fetch, the routine records the gap, leaves the mood where it was and does not post:

```
Wed 03:20  full cycle · metrics fetch FAILED · data_gaps=["metrics"] ·
           mood held at partly_cloudy (a missing signal is not a green
           signal — rule 18) · skip
```